`adspirer-search-docs` is a skill in the Adspirer Search Ads plugin for Claude whose subject is Adspirer itself. It answers questions on pricing, plans, quota and tool-call limits, and on what Adspirer can do. It also covers connecting an ad account, which platforms and AI clients are supported, security, and troubleshooting.